A team that wants Claude equipped for financial modeling, equity research, investment banking, private equity, or fund administration workflows can start from plugins that already exist for those areas. Anthropic has released them as open source, and the code sits in a public repository on GitHub. That repository can be added in Claude as a marketplace, meaning a collection from which plugins are added. The collection is Anthropic's financial services plugins, listed in Claude as Financial Services.